**Still getting a 400 after updating the agent**

A team updates its Claude Managed Agents (beta) agent off an old model, yet session creation keeps failing with a 400 error. Two things are worth checking. The session request may pin the earlier version, which still uses the old model, so the pin has to move to the new version. The advisor, a second model the agent consults, may also be on the old model. Either way the cause is an agent version that uses a retired model; when updating it, resend the model settings that should stay.